**A company I deal with runs on Anthropic's commercial services. Whose privacy policy applies?**

*An app I use is built on Claude through Anthropic's commercial offering. I assumed Anthropic's Privacy Policy governs whatever I type into it. Is that correct?*

Not in that arrangement. Anthropic's Privacy Policy does not apply where Anthropic acts as a data processor, meaning it processes personal data on behalf of a commercial customer that uses Anthropic's Commercial Services. In those cases the commercial customer is the controller of the data. If the company behind your app is such a customer, review that company's own policies to learn how it handles your personal data.